**Thread pool or plain loop for granting a plugin to several groups?**

*Python, Claude Enterprise Plugins API, one organization-owned plugin. I'd normally parallelize.*

Use the plain loop. Installation-setting writes for one plugin should go out one at a time:

```python
client = anthropic.Anthropic()
group_ids = ["rbac_group_01F3xQqQzXyWvUtSrQpOnMlK"]  # add the other groups

for group_id in group_ids:
    client.organization.plugins.installation_settings.update(
        group_id,
        plugin_id="plugin_01Hq3vX8kZcN2mB7pR4tY9wL",
        installation_preference="available",
    )
```

Each call sets one group's setting and needs the `write:plugins` scope. When several writes for the same plugin arrive together, the server handles them one after another and can answer some with `503` instead of applying them. That `503` carries `x-should-retry: true`. The write is safe to repeat, so wait a second or two and send it again.